Lena's Claude connector attaches résumés to candidate records. Occasionally a record says "attachment added" with no file behind it, because her code updates the record before it moves the file into place.

Claude's file transfers, which use the experimental MCP File Uploads and Downloads extension (`io.modelcontextprotocol/files`), set the order for the last step of an upload's second call. Once the earlier checks pass, the MCP server finalizes the file that it checked by copying it out of staging, the temporary location where uploads land. Only then does it run the tool and return the tool's result.

If the server can't finalize the file, it returns a result with `isError: true` and doesn't run the tool. The staged bytes are kept until `requestState`, the string linking the two calls, expires. Lena reorders her code to copy first. The extension may have breaking changes.